**If I'm going to kill a sandbox by hand on self-hosted Claude Managed Agents anyway, pausing the agent is redundant, right?**

It isn't, and the order matters. Pause the session's own agent first, and only then stop the sandbox. With the agent left unpaused, a new sandbox can repeat the tool call, which means the very action you were trying to halt can run again.

Make sure you pause the right agent, too. It has to be the one the session itself belongs to, and that agent can be a coordinator. On a self-hosted Claude Managed Agents server, once that pause is requested you can move on to stopping the sandbox, force-stopping the work item and replacing credentials.